**How high to set a new budget to unpause a session**

Consider a Claude Managed Agents (beta) session that has used $5 of list cost against a budget of "500" (the amount is in cents). A new budget of "800" sits above the consumed cost, so the paused work resumes without any further prompt. Removing the budget has the same effect. A `user.message` or any other sent event would leave the session paused. The state is identified by a `session.status_idle` event whose `stop_reason.type` is `budget_reached`.